A team on any paid Pipedrive plan can connect Claude to its customer relationship management data without writing code or building a custom integration. That is the claim made in the Claude marketplace, where "No coding or custom integrations required" and "Available on all paid Pipedrive plans" are stated for the official Pipedrive connector.